**`endpoint.url_validation`**

`endpoint.url_validation` is the event in the validation challenge that Zoom sends when a webhook URL is being configured. The handler answers by computing an HMAC-SHA256 hex digest of `payload.plainToken`, keyed with the secret token, and returning both the plain token and the digest as JSON. The Zoom plugin's RTMS webhooks reference reads the secret from `process.env.ZOOM_SECRET_TOKEN`:

```javascript
app.post('/webhook', (req, res) => {
  const { event, payload } = req.body;
  
  // Handle URL validation
  if (event === 'endpoint.url_validation') {
    const hash = crypto
      .createHmac('sha256', process.env.ZOOM_SECRET_TOKEN)
      .update(payload.plainToken)
      .digest('hex');
    
    return res.json({ 
      plainToken: payload.plainToken, 
      encryptedToken: hash 
    });
  }
  
  res.status(200).send();
  // ... handle other events
});
```